An agency recruiter who places warehouse managers spends his days moving between separate jobs: rereading past conversations, looking for patterns in his hiring records, finding new people and contacting them. He wonders whether he could do this work from inside Claude. The Metaview plugin in the Claude marketplace addresses that question. According to its listing, the plugin brings Metaview's hiring intelligence into Claude so that users can search, analyze and extract insights from their recruiting data. The listing names three further activities in one sentence: "Query conversations, source candidates, and start outreach." Sourcing means finding potential hires, and outreach means contacting them. He adds the plugin through the "Add to Claude" link on Metaview's marketplace page on claude.com.